# Troubleshooting: 404 `thread_not_found` when sending an async tool result

**Symptom.** A continue request on a Claude Messages API message thread (any request after the create request that started the thread) carries an async tool result and returns a 404 error with the code `thread_not_found`. The result is either a running result, which says that the call is still in progress, or a late result, which is sent for an earlier call in a later request.

**Possible cause: the thread expired.** Threads are short-lived. A call that takes minutes can last longer than its thread, and the request that delivers its late result gets the 404.

**Possible cause: the result is one that threads reject.** The error is expected in these cases:

| Result sent | Situation |
| --- | --- |
| Running or late | The tool was defined by a `tool_addition` block |
| Running or late | The preceding response has an unfinished server tool call, MCP connector call, or run of Claude's code |
| Late | The thread starts at a `compaction` block |
| Late | The preceding response ended the turn, and the thread's `tools` has a server tool |

Recent use doesn't rule the error out. It can appear on a thread that you have just used, and some threads don't take late results at all, which you learn only from this response. Every send of a late result needs a handler for it.

**Fix.** Build a new create request from your own copy of the conversation and include the result. Any result that works in a request without `thread` also works in a create request.

**If it recurs.** The new thread has a limited life too, and on some threads each request with a later result repeats the error. When most of your late results would outlive their thread, send the conversation without `thread`.